The MCP Scientific Computing Interest Group names several Model Context Protocol (MCP) working groups (WGs) as related, among them these three. The File Uploads WG is related because input datasets, mesh and geometry files, and other large files must be considered. The Progressive Disclosure WG is related because scientific servers often expose large, hierarchical tool surfaces that motivate organization beyond flat lists. The Registry WG is related because publishing and discovering servers for shared scientific software and datasets intersects with registry metadata.